# Why thinking can survive a compaction summary on the Claude API

Compaction shortens a long conversation by having the Claude API summarize earlier messages into a compaction block, which then stands in for those messages on later requests. That substitution matters for models with preserved thinking, because they run a prefix check: each earlier thinking block is checked against the conversation that produced it. A summary changes that conversation, yet the check accepts the replacement when the API itself wrote the summary. Thinking in the turns after the block can therefore remain valid.

Those turns are called kept turns, and they arise in two ways. Some are recent turns that the developer deliberately left out of the compaction request. Others arrived while the API was writing the summary in the background. The validity rules concern only applications that send thinking blocks back to a model with preserved thinking and also keep turns after a compaction block, after a summary of their own, or after a cut.

Timing decides which compactions affect a given thinking block. A compaction that ran before the thinking existed doesn't count against it. Thinking generated once a compaction block is in place is bound to that block, and later compactions leave it valid as long as they meet the conditions for kept thinking.

## Availability

The feature is in beta and uses the `compact-2026-09-04` beta header. It is offered, in beta on each platform, on the Claude API, Amazon Bedrock, Claude Platform on AWS, Claude Models on Google Cloud (Google managed) and Microsoft Foundry. The supported models are:

- claude-fable-5-2 and claude-fable-5-1
- claude-mythos-5-2 and claude-mythos-5-1
- claude-opus-5-6 and claude-opus-5-5
- claude-sonnet-5-6 and claude-sonnet-5-5
- claude-haiku-5-5